# Design note: access and accountability in Claude Tag

**Subject.** Claude Tag adds Claude to channels in a team workspace like Slack. It is available for Team and Enterprise accounts and was designed with organizations in mind. The organization has full control over how much access Claude gets to sensitive data and tools. This note describes the four places where that control appears.

**Settings are made channel by channel.** In each individual channel that Claude is added to, three things can be decided:

| Decision | Question it answers |
|---|---|
| Scope | What does Claude work on here? |
| Frequency | How often does it chime in? |
| Independence | How much can it do on its own? |

Two channels in one workspace can be set differently. Claude might speak up often in one and rarely in another.

**Reach across channels stops at public ones.** Claude can be given access to information and data from other public channels. Direct messages (DMs) and private channels stay private.

**Claude acts under its own accounts.** Beyond answering questions, compiling information from multiple sources, flagging issues and drafting whole documents, Claude can update and change things right in the team's tools. It does this work from accounts of its own. Every change is logged, and so is the person who requested it.

**Acting for an individual requires permission.** When it makes sense, Claude can also access one person's tools and respond on that person's behalf. It asks for permission every time it does so, which means that approval of one such action doesn't carry over to the next.